**Reading Zoom meeting quality scores**

To retrieve quality scores for meetings from the Zoom dashboard API, an app uses the granular OAuth scope `dashboard:read:meeting_quality_score:admin` or its counterpart `dashboard:read:meeting_quality_score:master`. Both are read scopes in the dashboard family. The endpoint they apply to is called Get meeting quality scores in `granular-scopes.md`, the file in the oauth skill of the partner-built Zoom plugin (Anthropic's knowledge-work-plugins repository) that maps Zoom endpoints to scopes.